**Two checks before an LLM feature ships**

Putting an LLM into a workflow calls for two checks in one example answer from Anthropic's claude-for-legal repository: the use case is compared against the registry of use cases, and someone confirms that an AIA, a requirement new AI use cases may trigger, is done before shipping. The answer is flagged ⚠️ as needing an AI governance triage, estimates a day, and offers to run this command:

```
/ai-governance-legal:use-case-triage
```

The example belongs to the `is-this-a-problem` skill of the product-legal plugin.